Tomasz, a freelance C++ developer, opens an empty main file for his first Zoom project on Linux and cannot tell where anything starts. He wants the one line that everything else hangs from.

The Zoom Video SDK for Linux exposes its features through a singleton hierarchy: there is one main SDK object, and the helpers for individual features are retrieved from it. The Video SDK Linux guide in the Zoom plugin of Anthropic's knowledge-work-plugins repository shows how to obtain it:

```cpp
IZoomVideoSDK* video_sdk_obj = CreateZoomVideoSDKObj();
IZoomVideoSDKAudioHelper* audio = video_sdk_obj->getAudioHelper();
```

The first line gives Tomasz the main object of type `IZoomVideoSDK*`. The second shows the next level of the hierarchy, where a feature helper comes from that object. Getting the singleton and its helpers is step one of the guide's three-step pattern.